Imagine that a tampered dependency gets built into the image a developer uses for self-hosted sandboxes on Claude Managed Agents, currently in beta. Would Anthropic notice? It would have no means to detect it, because Anthropic never examines the image or the runtime of a sandbox that a customer hosts. This kind of supply-chain compromise is invisible from Anthropic's position. The missing check is verification of the worker build, which Anthropic cannot perform for you and which stays with whoever operates the sandbox.